The `StreamEvent` dataclass in the Python Agent SDK carries a partial message update and has four fields. `uuid` uniquely identifies the event, `session_id` identifies the session, and `event` holds the raw Claude API stream event data as a dictionary. The fourth, `parent_tool_use_id`, is always `None`. These objects arrive only when `include_partial_messages=True` is set in `ClaudeAgentOptions`.

```python
@dataclass
class StreamEvent:
    uuid: str
    session_id: str
    event: dict[str, Any]  # The raw Claude API stream event
    parent_tool_use_id: str | None = None
```